**When a hook's approval of an edit is ignored**

Your Claude Code `PreToolUse` hook returns `"allow"` for a file edit, and the edit is prompted, blocked, or approved exactly as though no hook existed, although the hook's `updatedInput` is applied. That outcome is expected for calls that aren't read-only while the session is in plan mode. One tool escapes the limit: an answer combining `"allow"` with `updatedInput` still lets `ExitPlanMode` run unprompted.